Right after Anders added his organization's ID to `forceLoginOrgUUID` on the engineering laptops, Claude Code in the terminal began refusing every Microsoft Foundry request, even for people who hadn't signed in yet.

The laptops' managed settings hold `ANTHROPIC_FOUNDRY_API_KEY` with no resource and no base URL. When managed settings set a Foundry key (that variable or `ANTHROPIC_FOUNDRY_AUTH_TOKEN`) without `ANTHROPIC_FOUNDRY_BASE_URL`, they need `ANTHROPIC_FOUNDRY_RESOURCE` beside the key. If it's missing, Claude Code refuses each request to a Foundry resource once the computer has `forceLoginOrgUUID` or `allowedAdminConsoleOrgUUIDs`, even before a sign-in. This refusal applies outside Claude Desktop's sessions.

Anders adds the resource variable to the managed settings. His provider in the Enterprise Admin Console is Microsoft Foundry, so he copies the resource from the **Connection** page. Any other resource would cause Claude Code to refuse each Foundry request after a sign-in.